The customer's own bucket and key setup in Enterprise Frontier Safeguards (EFS) fits two situations for a platform that serves customers with Claude. The first is a customer who needs to keep safety data in their own cloud account. The second is a customer who needs to be able to revoke their key. In either case, the platform should use the customer's own bucket and key.